A workspace administrator wants to tidy up. Her plan is to see which projects exist starting from the oldest, inspect one of them closely, and learn which call would remove it. She has access to Anthropic's Compliance API.

Three project endpoints cover those steps:

```
GET    /v1/compliance/apps/projects
GET    /v1/compliance/apps/projects/{project_id}
DELETE /v1/compliance/apps/projects/{project_id}
```

List projects, the first call, returns project metadata and supports filtering. Its results are sorted chronologically, time ascending, by `created_at`, so the earliest-created projects appear first, which is the order she wanted. The second call, Get project details, returns detailed information for the one project named by `project_id`. The third, Delete project, uses the same path with the `DELETE` method and deletes that project for compliance purposes. Since details and deletion share a path, the method alone decides which action happens.